A front-end developer at a real-estate firm is building a table of agent sessions with Previous and Next buttons. She needs to know where the rows are in the response and when each button should be grayed out.

The response of List Sessions (`GET /v1/sessions`) in the Claude API's Managed Agents beta has three fields that cover this:

- `data` is the list of sessions, an array of `BetaManagedAgentsSession` objects. These are her rows.
- `next_page` is an opaque cursor for the next page, and it is null when there are no more results.
- `prev_page` is an opaque cursor for the previous page, and it is null on the first page.

A cursor is a string such as `page_MjAyNS0wNS0xNFQwMDowMDowMFo=`, which she passes back unchanged in the `page` query parameter. She disables Next when `next_page` is null and Previous when `prev_page` is null.